**Q: We deleted our old Anthropic organization, so how can our S3 bucket fail activation with `already_registered`?**

External Storage (customer-owned storage for Enterprise Frontier Safeguards, beta) of a deleted organization can still count. When `failed_checks` holds one object with that `check`, another Anthropic organization has used part of the setup, or the bucket name is in use in a different AWS account.

If another organization has used this AWS account, you can keep the account. Confirm that you deployed Anthropic's setup file for this bucket, then call the Admin API activate request again. If the check still fails, or no other organization has used the account, register a new bucket name with its own key and roles. Tell your Anthropic account team if the new bucket fails the same way.